**Q: I have a coordinator agent in Claude Managed Agents that delegates to a "researcher" agent. I updated the researcher, so I assume the coordinator now calls the latest version?**

That assumption is wrong. In Claude Managed Agents (beta), an agent listed in another agent's `subagents.predefined_agents` or `workflows.predefined_agents` stays at its listed version, even after the listed agent itself gets updated. Your coordinator, the agent that hands out the work, is still pointing at the earlier researcher.

To move it forward, update the coordinator with `agents.update()` and send the list again, naming either the researcher's new version or no version. A coordinator update that doesn't resend the list leaves the researcher at its old listed version.